The Affinity listing in the Claude marketplace, found at claude.com/marketplace/plugins/affinity, presents a plugin that brings a firm's Affinity data into Claude. Its tagline reads "Search, update, and prep deals without switching tabs." The listing carries an "Add to Claude" link and names the tools that the plugin provides.